Two tool calls to confirm means two separate requests on a self-hosted Claude Managed Agents server, unless the session has async tools, in which case the limit doesn't apply. Bundling a confirmation with a message, a tool result, or a second confirmation produces a `400` error. When you move event-sending code from the hosted service, check each place that sends `user.tool_confirmation`.